Many people want to handle their money well yet have no time, aptitude, or interest for sitting in an app, according to Aaron Dignan, VP of Product & AI at Rocket Money. He compared the situation to taking an Uber or a Waymo, which gives riders what was reserved for a celebrity 20 years ago: what belonged to the 1% eventually reaches everyone through technology. A personal finance expert is the next such thing, he argued in Anthropic's Q&A, and Rocket Money's Claude-based assistant Rowan is its attempt to deliver one.